**Our team wants to reuse cached prompts in both direct Messages API calls and Managed Agents. Which platforms give us both, and is either one still in beta?**

Three platforms list prompt caching for both APIs: the Claude API, Claude Platform on AWS, and Claude Models on Google Cloud (Anthropic managed). Prompt caching is the feature that lets the API resume from a prompt prefix it has already processed.

On those three platforms, the status depends on the API. Through the Messages API, prompt caching is available for all models. Through Managed Agents, it is in beta, also for all models.

The two APIs are used differently as well. Messages API requests opt in with `cache_control`, while Managed Agents has caching always on.